**New here. Can the Epiq Access plugin for Claude tell me a matter's project number? I'm assuming it can also show what I'm able to open.**

You're right on both points. The plugin's Claude marketplace listing describes three lookup uses and gives a sample question for each:

- To identify active projects and their key details, ask something like "What's the project number for the Henderson matter?"
- To identify the workspaces and applications available to you, ask "What apps do I have access to?"
- To discover reports and open dashboards, say "Show me my dashboards."

Each request is written in everyday language, and the listing says the data can be found without navigating the Epiq Access platform.